“Claude usage in this subscription is already linked somewhere else” and “This subscription couldn’t be linked” are messages that Claude Platform's Verification Portal can show for a verified Azure subscription that didn't link. For the first, try the link one more time and contact your account team if the message returns. For the second, send the account team the subscription ID. If your own customers use Claude through your product, don't relink at all; contact the account team.